Claude Tag, the Slack integration in beta on Team and Enterprise plans, is consumption-based. Spend follows usage, not the number of people. A Primary Owner or Owner controls that spend from the usage settings in the admin console. The same page holds usage analytics, which break spend down channel by channel.